**My Claude API app is slow, not expensive. Which workflow?**

*Will `/claude-api cost-optimize` speed things up too?*

Pick `latency-optimize`. It is the sibling workflow of `cost-optimize`, and it is the one to use when response time is your constraint and spend is not. The `cost-optimize` workflow targets the money paid per completed task on the Claude API, and some of its levers work against speed. Batch processing adds latency above all, and re-running failures at higher effort adds it too. So decide by what limits you: dollars point to `cost-optimize`, and response time points to `latency-optimize`. If both matter, report seconds alongside dollars.